**An HTTP client that gives up too early**

Some clients abandon any request that runs past a fixed total duration. If that duration is shorter than the time that the Claude API allows a request to run, the client may stop waiting before the response comes back. Raise the whole-request limit until it matches or exceeds the server timeout. This client timeout check is one of the points to confirm before using Resumable Messages, the beta feature enabled by the `resumption-2026-10-08` header, and letting the SDK resume automatically does not remove it.